`server_timeout_minutes` is a top-level request field that shortens the server timeout, the time the API spends on one request. It generally takes an integer from 15 to 60 and needs the Resumable Messages beta header, `resumption-2026-10-08`. On Claude Models on Google Cloud (Anthropic managed), choose a value from 15 to 29. That range lets the turn pause ahead of the 30-minute point, where the platform can end a request without giving a resumption token, the value used to continue the turn.

This fragment shows the field in a request body:

```json
{
  "server_timeout_minutes": 29
}
```